**Briefing for Security Team Leads: Workload and Training in Defense.com Threat Analysis**

*What is it?*
Defense.com Threat Analysis is a plugin listed in the Claude marketplace. It connects Claude to a user's Defense.com portal, where Claude can then query open threats, security issues and the status of remediation, the work of fixing them. The listing summarizes it this way: "Access your Defense.com portal to view open threats, security issues, and team workload".

*Can it show how work is spread across a team?*
Yes. Viewing team workload and assignments from the portal is one of the plugin's stated features. Two tools, the named operations that the plugin offers Claude, bear on it: `get_workload_analysis` and `get_threats_by_assignee`. Assignee is also one of the four filters for threats and security issues, alongside risk level, source type and keyword.

*Does it offer anything for staff training?*
It includes interactive security training sessions. The session tools are `start_training_session`, `submit_training_answer`, `get_training_hint` and `get_training_session_status`.

*Is there training material apart from those session tools?*
Three further training and awareness tools are listed. By their names, `generate_training_questions` produces questions, `get_training_for_threat` retrieves training for a threat, and `get_security_awareness_brief` retrieves a security awareness brief.

*How much of the plugin do these features make up?*
Of the sixteen tools in the Defense.com Threat Analysis listing, seven concern training or awareness, one is the workload analysis tool, and the other eight query threats.